**One of our engineers already has a custom spending cap. I assume I have to delete it before giving her a new one, or I'll end up with two?**

No deletion is needed. `POST /v1/organizations/spend_limits` in the Claude Enterprise Admin API is an upsert: if the member already has a per-user override, the new value overwrites it in place, and if she has none, one is written. A per-user override is a spend limit set for one member instead of the limit she would otherwise inherit. The call requires an Admin API key with the `write:spend_limits` scope, and it returns the SpendLimit object reflecting what was written. This API is in public beta and is available to organizations on Enterprise plans with usage credits enabled.